A secret stored in a Claude Managed Agents vault as an `environment_variable` credential can be written into an outgoing request's headers, its body, or both. Choosing between those places takes two booleans, `header` and `body`. They belong to an object called `injection_location`, which may be left out and which is placed in `auth` at the same level as `networking`, not nested under it. This value allows headers and excludes the body:

```json
"injection_location": { "header": true, "body": false }
```